**Too many `report.html` files to keep track of**

Running a summarization eval and a search eval through `/claude-api hillclimb` at the same time yields two flow directories, each holding its own `report.html`. A single page of links spares the user from hunting through folders. The full viewer can generate that page as `index.html`, covering each child flow's report, with the command `build-report.mjs --index .claude/hillclimb/`. This is a full-viewer feature, so `build-report.mjs` has to be on disk.